**Finding people who can share Claude Code best practices**

Power users of Claude Code can pass their best practices on to the rest of a team, and an organization needs a way to find them. Per-member patterns provide it: Claude Code usage analytics shows every member's email address beside the lines of code they accepted this month. This view is called Individual usage. Team plan Owners and Primary Owners can open the analytics, as can Enterprise Owners, Primary Owners and Admins who hold the required seat, and Claude Console users with an Admin, Billing or Developer role.